**`connection_type` and `connection_auth_target`**

`connection_type` and `connection_auth_target` are fields in the pushed authorization request, the JSON POST that passes approval details from your back end to `https://auth.claude.com/v1/oauth/par`. With the values below, they mark the request as one for Linked billing, the beta Claude Platform OAuth feature that bills Claude API requests to a customer's Claude organization.

```json
"connection_type": "organization_shared",
"connection_auth_target": "platform"
```